A developer at a furniture retailer manages the company's Claude Platform setup as code with the Anthropic Terraform provider (`anthropics/anthropic`). During one `terraform apply`, the office network blips while a new workspace is being created. The run stops with an error, and the developer wonders why the tool didn't simply try again.

That behavior is deliberate. After a server error or a dropped connection, the provider doesn't retry most creates. The first request may have succeeded even though the response never arrived, and sending it again could make a second copy of the same object. The provider avoids that duplicate by stopping.

The developer shouldn't wrap the apply in a blind retry loop. The next step is to check whether the workspace exists, and to import it into Terraform state if it does.